These commands build a platform's storage for Enterprise Frontier Safeguards (EFS), in beta on Google Cloud:

```bash
gcloud auth application-default login
terraform init
terraform plan -out=efs.plan
terraform apply efs.plan
```

They act on `main.tf`, which sits beside the `module` folder. Its module block takes `source = "./module/cms-setup"`, the bucket project in `project_id`, the organization ID from the Claude Console's organization settings in `anthropic_org_id`, plus `contents` and `buckets`. The file outputs `module.anthropic_cms.enrollment` under the name `anthropic_enrollment`, and the block is declared as `module "anthropic_cms"`.